**Seeing what kind of charge made up a Claude bill line**

To learn whether spend came from tokens or from something like web search, and which type of token drove the token share, query cost rather than usage. The beta Usage and Cost Analytics API offers this breakdown only on `GET /v1/organizations/analytics/cost`. It uses none of the five grouping slots, so a fully grouped query can still add it. `group_by[]=cost_type` produces the per-charge rows, and `group_by[]=token_type` produces the per-token-type rows.